**My Java job loops over a Managed Agents session's files to fetch the agent's results. Should it try to download every entry it finds?**

It shouldn't. The session-scoped list, which you get from the beta call `client.beta().files().list(...)` with `scopeId` set to the session ID, also holds the files you mounted into the session yourself. Check `entry.downloadable()` and skip the entries that aren't downloadable. With `.orElse(false)`, an entry that has no value is skipped too:

```java
var page = client.beta().files().list(FileListParams.builder()
    .scopeId(session.id())
    .addBeta("managed-agents-2026-04-01")
    .build());
for (var entry : page.autoPager()) {
    if (!entry.downloadable().orElse(false)) continue;
    System.out.println(entry.id() + " " + entry.filename());
}
```

Put that guard at the top of the loop in your Anthropic Java SDK code, ahead of the `client.files().download(entry.id())` call that fetches each file.